**From commit to branch: the path of an agent's change**

An agent in a self-hosted Claude Managed Agents session can edit a repository, commit the result and push it. Four rules of the server shape that path, and this passage follows them in order.

*Authorship.* Each commit carries an author. Unless the operator chooses another, the name is `Claude` and the address is `noreply@anthropic.com`. The replacements are `git.commit_author_name` (`CMA_GIT__COMMIT_AUTHOR_NAME`) and `git.commit_author_email` (`CMA_GIT__COMMIT_AUTHOR_EMAIL`), and the two are set together.

*Destination.* The server then checks which ref the push changes against `git.allowed_push_refs` (`CMA_GIT__ALLOWED_PUSH_REFS`). This list has no default, and agents can't push at all while it is unset. Every entry sits under `refs/heads/`. A trailing `/` opens all branches below the entry, and an entry without one opens exactly one branch. Two kinds of push fail whatever the list says: one that deletes a branch, and one that changes something other than a branch, such as a tag.

*Size.* One push can send at most `git.max_push_bytes` (`CMA_GIT__MAX_PUSH_BYTES`) bytes. The default is `2147483648` (2 GiB), and the lowest accepted value is `1048576`.

*Authentication.* The Git host must take the token as the password of HTTP Basic authentication, under the username `x-access-token`.

```yaml
git:
  commit_author_name: Translation Agent
  commit_author_email: translations@example.com
  allowed_push_refs:
    - refs/heads/i18n/
    - refs/heads/staging
  max_push_bytes: 104857600
```

With this block, a push to `refs/heads/i18n/french` is allowed because its branch lies under `refs/heads/i18n/`. A push to `refs/heads/staging` matches the second entry. A push to `refs/heads/staging-2` matches neither entry. Allowed pushes can send up to 104857600 bytes (100 MiB), and the commits show `Translation Agent` as the author.